**New to this. How do you get started with linked billing on the Claude Platform, both as a company building a tool and as a customer using one?**

The steps depend on which side you're on. Linked billing, which became available in beta on the Claude Platform on November 17, 2026, lets a third-party platform's customers pay for Claude API usage without sharing an API key. A third-party platform adds support by creating an app in Console and following the steps in the docs. A Claude Platform customer links its organization from any supported platform. To see which platforms offer linked billing, customers can look on Claude Marketplace.